**`user_prompt` on the `claude_code.interaction` span**

The `user_prompt` attribute of the `claude_code.interaction` span, the root span of a turn in Claude Code's beta tracing, holds the prompt text. Its value is `<REDACTED>` unless `OTEL_LOG_USER_PROMPTS` is set:

```bash
export OTEL_LOG_USER_PROMPTS=1
```

Two neighboring attributes need no such gate. `user_prompt_length` gives the prompt's length in characters, and `interaction.duration_ms` gives the wall-clock duration of the turn.